While investigating an account, a Claude Enterprise organization may find that an Admin API key created by the person still authenticates after they were signed out. Stopping an Enterprise Admin API key takes a deletion in one of two places: the **Keys** section at `https://claude.ai/admin-settings/api-access` (**API** under **Organization settings**), or `https://admin.claude.com/api-keys` when the first page doesn't list it. This separate step is needed because API keys are among the things that the beta Admin API request `POST /v1/organizations/users/{user_id}/sign_out` doesn't end.